An advisor in a two-person practice expects a retired couple to ask about two market topics tomorrow. She wonders whether the published research in her briefing will be a paraphrase or the findings as they were first written up.

In Anthropic's Claude for Financial Advisors plugin, the `/pre-meeting` skill builds the client review prep doc, and a subagent named `claude-for-financial-advisors:research-read` reads the connected research platform (for example Capital Group). That subagent writes each topic's findings, citations and links. The skill tells Claude to place the returned entries in the doc's research block, in the order the topics were searched, with wording, citations and links unchanged. Claude is not to summarize, merge, reword or add to them, and it adds no "not a recommendation" line. Her two topics therefore appear as the subagent wrote them, in search order.